Import and require relationships between components appear on an interactive architecture map as gray dotted lines in #6b7280. When one part of the system activates a plugin or skill, the link is instead an orange line in #f97316 with a long-dash pattern of 8,4. The code map template, which the playground skill in Anthropic's Playground plugin uses for codebase diagrams, names the first type `dependency` and the second `skill-invoke`.